Keeping round records alive after the machine is gone matters whenever an eval hill-climb of a Claude app runs somewhere temporary, such as a remote session or a CI runner. Files saved only there can disappear with the environment. `/claude-api hillclimb` handles this by making an extra copy, round by round, in storage that outlasts the session or machine. The thing to copy is each round's `vN/` directory.